**Worked example: is the Enterprise Admin Console available to this team?**

Consider an IT admin whose company runs Claude Desktop with Amazon Bedrock as its inference provider, the cloud service that handles model requests. The admin has read about the Enterprise Admin Console, an optional web console that Anthropic announced in beta on September 8, 2026, and wants to know whether the company can use it.

*First condition: the kind of deployment.* The console is for organizations that run Claude Desktop on third-party clouds. This company runs it on Amazon Bedrock, so it meets the condition.

*Second condition: setup by Anthropic.* Running on a third-party cloud is not sufficient alone. The console is available only after Anthropic has set up an organization for the company's deployment.

*The order of actions.* The admin's first move is therefore to ask the company's Anthropic representative. Signing in at claude.ai/admin-settings comes second.

*What the admin can then configure.* Suppose the admin's list of tasks covers choosing the inference method, deciding which MCP (Model Context Protocol) servers and plugins the app uses, setting the users, and assigning access by role. Every item on that list matches something the console handles, since admins set the inference method, MCP servers, plugins, users, and role-based access there.